An agency has sent questions to one of Mei's clients. While setting up the engagement, she has to say what kind of work it is and how confidential it is, and she wants to see the options first.

The matter-workspace skill in the regulatory-legal plugin of Anthropic's claude-for-legal repository asks for both during the intake for `/regulatory-legal:matter-workspace new`. Its matter types for regulatory-legal are rulemaking, comment period, gap remediation, agency inquiry, enforcement response, standing topic and other. The skill tells Claude to read the plugin's practice profile for typical categories.

The confidentiality levels are standard, heightened and clean-team. Heightened prompts extra care in cross-matter settings. Mei can pick agency inquiry as the type and then choose one of the three levels.